**Q: Our team pastes the same long report-formatting instructions into prompt after prompt. Can Claude reuse them, and can it produce Word and Excel files too?**

Agent Skills on Claude Platform address both needs. A skill is a reusable package that holds instructions, metadata and, optionally, scripts. Claude uses a skill automatically when it is relevant to the task at hand.

Skills come in two kinds. For your house formatting rules, write a Custom Skill and upload it to your workspace. For office documents, Anthropic offers pre-built Agent Skills that cover PowerPoint, Excel, Word and PDF files, so you don't have to author those yourself. Scripts are not required, which means a skill made of instructions and metadata is valid.